**Why Claude reaches a service in one Slack channel but not another**

Suppose Claude Tag handles a connected service without trouble in one Slack channel, then says in a second channel that it has no access to it. The first channel is receiving the connector, Claude's link to that service, through its own page, its workspace, or a bundle of access items that applies to it. Most likely the second channel receives it through none of them. The behavior comes from Claude Tag's rule that access is applied per place, meaning one channel having a connector doesn't give it to every other channel.